To inspect, edit or remove an existing organization webhook endpoint, a program addresses it by ID at /v1/organizations/webhooks/{webhook_endpoint_id}. Inspection uses GET and editing uses POST, and the response in both cases is a `BetaOrganizationWebhookEndpoint`. Removal uses DELETE and responds with a `BetaDeletedOrganizationWebhookEndpoint`. For TypeScript, Anthropic's SDK maps these to the beta methods `retrieve`, `update` and `delete` of `client.beta.organization.webhooks`.

```ts
const webhooks = client.beta.organization.webhooks;

webhooks.retrieve(webhookEndpointID, { ...params }) // GET
webhooks.update(webhookEndpointID, { ...params })   // POST
webhooks.delete(webhookEndpointID, { ...params })   // DELETE
```